# Design note: pairing a Slack workspace with Claude Tag a second time

A Slack workspace pairs with one Claude organization at a time, and Claude Tag needs that pairing to run `@Claude` there. Starting a workspace over with clean data, or handing it to another Claude organization, therefore begins with a disconnect.

**Ending the current pairing.** Under **Claude's access > Channels > Slack**, the **General** tab lists **Connected workspaces**. Clicking **Disconnect** on the row, typing the workspace's name and clicking **Disconnect** again revokes the pairing and irreversibly deletes the workspace's Claude data. With **Enable Claude Tag in Slack** off, the list sits under **Claude Tag in Slack** in Claude Tag admin settings.

**No reinstall.** Disconnecting leaves the Claude app installed in Slack. A workspace admin can send `@Claude connect` in the workspace to pair it again, with the same Claude organization or a different one.

**Where the new code goes.** The disconnected workspace drops out of **Connected workspaces**. An organization that had no other connected workspace sees, at the top of Claude Tag admin settings, that it was disconnected from Slack. The **Reconnect** button shown there reopens the pairing dialog, which takes a fresh code from `@Claude connect`.

**Timing.** A new pairing to the same organization that arrives while deletion is still starting can cancel the deletion. If removing the data is the goal, wait a few minutes before pairing again. After the deletion has run, the new pairing begins without the deleted data.

**Bundles.** Bundles are the property of the Claude organization, not the workspace. The disconnect removes only their bindings to that workspace and its channels, and the organization can go on adding them to other workspaces and channels.